A software team lead wants to hear, from the people who build the tools, how an AI code editor works with a frontier model. She cannot commit to a scheduled live event and needs something she can watch when her calendar allows. The webinar "How Cursor is pioneering new coding frontiers with Claude Opus 4" fits, because it is offered on demand in the resources section of claude.com, at https://claude.com/resources/webinars/how-cursor-pioneering-coding-frontiers-claude-opus-4.

It is presented as a technical deep dive, and its speakers come from both companies. Anthropic is represented by Dianne Penn, Head of Product Management (Research), and David Hershey, Member of Technical Staff. Cursor is represented by Aman Sanger, its Co-Founder and CTO. The lead therefore hears from the maker of Claude Opus 4 and from the maker of the editor in one session.